The `status` field in a Safety Case file is the thing to read when an alert fires for that file. In Enterprise Frontier Safeguards (beta), a Safety Case is Anthropic's request that your team investigate messages, written to `review-cases/` in your Case bucket. Anthropic can overwrite the file, for example when the case closes. As a result, an Amazon EventBridge rule watching writes to an Amazon S3 bucket can match one file more than once, and `status` shows the case's state.